**Usage & Cost Admin API: what it is for**

The Usage & Cost Admin API gives an organization programmatic access to its Claude API usage and cost data. Teams commonly call it for four jobs. Usage monitoring tracks consumption patterns so that costs can be optimized. Cost attribution allocates expenses across teams or projects by workspace. Cache analysis measures and improves cache efficiency. Financial reporting produces executive summaries, budget reports and chargeback reports. Requests are authenticated with an Admin API key from the Claude Console.